# Decision guide: how wide should a Claude Tag Bundle Domain's `match` be?

In the Claude API's beta Claude Tag endpoints, a Bundle Domain is a network rule, and its `match` object selects the requests that the rule covers. Update Bundle Domain accepts four optional fields there. For each one you can omit it, which leaves it unchanged, or send a complete list. Three of the four also accept null.

| Field | What a list holds | What null covers |
|---|---|---|
| `hosts` | Hostnames, or `*.` followed by a domain | Not offered |
| `methods` | HTTP method names | Every method |
| `path_patterns` | RE2 regular expressions | Every path |
| `ports` | Port numbers | Every port (not for an allow rule) |

**Which hosts?** For a domain together with its wildcard form, list both, as in `["example.com", "*.example.com"]`, because `*.example.com` leaves out the bare `example.com`. To allow every host, send exactly `["*"]`. That value is unavailable in a block rule and cannot be mixed with other hosts.

**Which methods?** Choose from `"GET"`, `"HEAD"`, `"POST"`, `"PUT"`, `"PATCH"`, `"DELETE"`, and `"OPTIONS"`. Null includes `POST` and `DELETE`, so on an allow rule send a list when those should not be covered.

**Which paths?** A pattern may match at any position in the path. When the rule is meant for the start of the path, anchor it, as `^/docs(/|$)` does.

**Which ports?** An allow rule must list its ports, for example `[443]`. Null is only an option when the rule is not an allow rule.